**I had to redo the certificate-issuing step, so there's a spare Secret lying around. Old CA is revoked now. What's safe to remove? Helm install of a Claude Enterprise MCP tunnel, where we supplied both the CA and its key.**

With the old certificate authority (CA) revoked, two kinds of Secret can go. Delete the old CA's Secret, using the name you recorded from `certificates.caSecret` before changing that value. Also delete any unused new Secret left over from the repeated step, such as your spare.

Two must stay: the `mcp-tunnel` Secret, and whichever Secret `certificates.caSecret` names now. Compare your spare's name with that value before deleting it. Do this cleanup in each cluster, not only the one where you repeated the step.